Yesterday afternoon an administrator at an accounting firm rolled out Claude for Word by uploading its custom manifest, an XML file used when the Office Store is disabled. This morning three accountants message him that Word looks unchanged, and he considers redoing the whole rollout.

Waiting is the better first move. After a custom manifest deployment, the Claude for Word add-in can take up to 72 hours to appear for the assigned users, and they may need to restart the Office app to see it. He tells the accountants to close and reopen Word and to look for Claude in the Home ribbon. On first use, each of them signs in with their Claude credentials.